The owner of a coffee subscription service plans two campaigns, one to re-engage quiet subscribers and one to win back people who left. She wants to know how many unsubscribes to brace for and how many people might act.

Anthropic's Marketing plugin, in the anthropics/knowledge-work-plugins repository, has an email-sequence skill with expected ranges for both types. Re-engagement sequences are benchmarked at a 15-25% open rate, a 2-5% click-through rate, a 3-8% conversion rate and a 1-2% unsubscribe rate. Win-back sequences are benchmarked at 15-20% opens, 2-4% click-through, 1-3% conversion and 1-3% unsubscribes.

By these figures, she should set a lower conversion target for win-back than for re-engagement and allow for up to 3% of win-back recipients to unsubscribe. If she runs `/email-sequence` and describes her industry and audience, the skill directs Claude to adjust the benchmarks accordingly.